**Three checks for a Zoom PKCE implementation**

Three questions catch the usual errors in a Zoom OAuth flow that uses PKCE (Proof Key for Code Exchange). Was the secret `code_verifier` stored so the callback can reuse it? Is the challenge method `S256` rather than `plain`, which is less secure? Has the verifier been kept out of view instead of being exposed? Each question matches one entry under "Common Mistakes" in the PKCE guide of the Zoom plugin, which lives in Anthropic's knowledge-work-plugins GitHub repository.